**Q: My Claude Managed Agents agent updates records and browses the web for context. It also has MCP tools. What should I restrict?**

Take the two input sources separately. In Claude Managed Agents (beta), webpages and search results are untrusted input. For an agent that can write files or change records, turn off the web tools (`web_fetch` and `web_search`) or limit them to sites you operate or trust.

MCP results and repository files are untrusted as well. An agent that reads them should have only the tools it needs enabled. Set `always_ask`, the policy that holds each call for approval, on an MCP tool that writes in either of two cases: you cannot undo its changes, or text in a tool result should not be enough to make it run.